**Q: We have content capture off in Claude Desktop on 3P, but I'm seeing snippets of a skill's text in our collector. Where's that coming from?**

Skill scanning can produce that. If it is turned on in Claude Desktop on third-party (3P), the telemetry export carries records of scan results:

- `custom3p_skill_scan_completed` for skills
- `custom3p_plugin_scan_completed` for uploaded plugins, in Claude Desktop 20.10192.0 or later

A record's summary can quote the skill or plugin that was scanned, and this holds even when content capture, the `otlpContentCapture` key, is off. Scan records are one of two kinds that can carry text from the user with content capture off. The other kind is a rating of one of Claude's replies, which includes the user's typed comment.